**A prompt blocked with a message about a hook timeout**

When a prompt sent through the Claude Agent SDK is blocked, a message identifies a hook and its timeout, and the session stays alive, a hook callback ran too long. On Claude Code versions before v2.1.208, the same situation terminated the query with `error_during_execution` instead. The two hook events that produce this result on a timed-out callback are `UserPromptExpansion` and `UserPromptSubmit`.